Receiving a tool's input from the Claude API piece by piece, without server-side buffering, takes two settings: the request must have streaming enabled, and every user-defined tool that should stream this way must opt in individually. No separate event channel is involved, since the fragments travel in the Streaming messages events already used for standard tool use. The per-tool opt-in for this feature, fine-grained tool streaming, is `eager_input_streaming` set to `true`.